**How to submit your first message batch with the Anthropic Python SDK**

A message batch is a group of Messages requests handed to Claude in one submission through the Message Batches API. These steps follow the Claude Cookbook's batch processing tutorial, published October 8, 2024, which uses the `client.beta` namespace of the Python SDK.

1. Install the SDK with `pip install anthropic`.
2. Import `anthropic` and `time`, create a client, and store the model name in a constant. The `time` module is for pausing later, when you check on progress.

```python
import time
import anthropic

client = anthropic.Anthropic()
MODEL_NAME = "claude-sonnet-5-5"
```

3. Write each request as a dictionary with two keys. The `custom_id` key holds a string that labels the request. The `params` key holds the Messages parameters: `model`, `max_tokens` and `messages`.

```python
question = "How do solar panels convert sunlight into electricity?"
batch_requests = [
    {
        "custom_id": "question-0",
        "params": {
            "model": MODEL_NAME,
            "max_tokens": 1024,
            "messages": [{"role": "user", "content": question}],
        },
    }
]
```

4. Pass the list to `create` as the `requests` argument.

```python
response = client.beta.messages.batches.create(requests=batch_requests)
print(f"Batch ID: {response.id}")
print(f"Status: {response.processing_status}")
print(f"Created at: {response.created_at}")
```

What comes back describes the batch itself: its `id`, its `processing_status` and its `created_at` timestamp. In the tutorial's run of four questions, the ID printed as `msgbatch_01GgqTz9XzriGNHzTSGZsJJ8` and the status as `in_progress`, meaning the new batch was still being worked on. The status became `ended` when processing finished. Keep `response.id`, because the calls that check the batch and read its results take that ID.